Testing a prompt for Claude involves building a test dataset, running an evaluation (an eval) and grading the results. Claude Academy's course "Claude on Google Cloud" has a lesson for each of these steps, with separate lessons for model based grading and code based grading, and one more on a typical eval workflow. They are grouped in the module titled "Prompt evaluation".